**How to block an MCP tool on Claude Desktop in Claude for Government**

To keep Claude from using one of a connector's tools on Claude Desktop, a Claude for Government administrator takes two actions: put the tool on the list, and turn its switch off. Omitting the tool is not enough, because an unlisted tool is a separate state with no block on it. Off, on and unlisted are the three options for each tool that the MCP server offers, and they are set under the connector's **Tool policy**.